Looking up a Zoom Phone recording by its call ID and downloading a phone recording are separate API endpoints that share one OAuth permission. The granular scopes reference in the OAuth skill of the Zoom plugin for Claude pairs both "Get recording by call ID" and "Download a phone recording" with a scope that comes unsuffixed, as `:admin` and as `:master`. That shared scope is `phone:read:call_recording`.